Fergal Reid, a VP of AI, is one of the customer experience leaders quoted on Anthropic's customer support solutions page. Reid said: "With Claude, we're not just automating customer service—we're elevating it to truly human quality." According to Reid, that shift lets support teams think more strategically about customer experience and about what makes interactions valuable.